A context window is not the same thing as training data. For a language model such as the one underlying Claude, training data is the large corpus the model learned from. The context window is the text the model can look back on and reference while producing new text, a kind of "working memory." Retrieval augmented generation (RAG) relies on the second of these: it passes documents or material from an external knowledge base into the context window.